A plugin that is hidden from an organization's members can still load when Claude works in a Slack channel, provided an admin added that plugin in Claude Tag. Owners of Claude Team or Enterprise organizations should account for this when they hide a plugin so that members can neither see it nor install it. The availability value that does the hiding, chosen under **Default access** in the plugin's row menu in **Organization settings**, is **Not available**.